A plugin in a public GitHub repository can clear validation in the developer portal (claude.ai/directory/manage) and still be stopped at the next step for missing GitHub access. The reason is timing: Anthropic's directory confirms that your connected account can push to the repository at the point of creating or submitting a submission. Validation of a public repository skips that confirmation, so a passing result from **Validate** doesn't show that GitHub is connected.